A construction-scheduling vendor buys all of its model usage through Microsoft Foundry and wants its new agent's calls to travel the same route. The developer is about to write a custom agent loop just to control where requests go.

Self-hosted Claude Managed Agents covers this. You run the server, which includes the agent loop, and it sends each model call to the inference provider that you configure. It is the option to choose when model calls must go to Amazon Bedrock, Claude Models on Google Cloud (Google managed), Microsoft Foundry, or your own model gateway.

The applications, server, database, and workers sit inside your network, and the server is the component that calls out to the provider. The default provider is the Claude API, so the vendor has to configure Microsoft Foundry as its inference provider. With cloud sandboxes or self-hosted sandboxes, the model runs at Anthropic.